A developer maintains a log-shipping daemon written in Rust and wants it to ask Claude for a one-line summary of each crash report. Her first plan is to hand-roll HTTP requests and define her own structs for the JSON bodies.

Anthropic publishes a Rust SDK for the Claude API, which removes the need for that hand-written layer. The SDK is in beta, and it lives on crates.io under the crate name `anthropic`. Two commands set up the project:

```bash
cargo add anthropic
cargo add tokio --features macros,rt-multi-thread
```

The first command brings in the SDK itself. The second adds `tokio` with the `macros` and `rt-multi-thread` features, which Anthropic's starter example pairs with an async `main` marked `#[tokio::main]`. She should note the beta status when she records the new dependency for her team.